Making a leak between tenants structurally impossible is the goal for a team that runs a multi-tenant SaaS product on AWS and has no dedicated security engineer. Whether that team is designing tenant isolation or fixing an existing design, the Claude marketplace plugin AWS Startups Solution Architecture has a skill meant for the job, named `multi-tenant-isolation`.